Dele teaches a coding workshop and wants every student to pull Claude Code plugins from the tagged `v2` version of his GitHub repository rather than from the default branch, where he keeps experimenting.

The GitHub shorthand of `claude plugin marketplace add` covers this. The command adds a marketplace, a place Claude Code installs plugins from. Given `owner/repo`, `owner/repo#ref`, or `owner/repo@ref`, it creates a `github` source and clones the GitHub repository, pinned to `ref` when one is given. Either of these lines works for his students:

```bash
claude plugin marketplace add your-org/your-marketplace#v2
claude plugin marketplace add your-org/your-marketplace@v2
```

Leaving off the suffix, as in `your-org/your-marketplace`, clones the repository without a pin. The owner and the repo in the shorthand must both follow GitHub naming rules.